# Comparison: the mobile app and the web as Claude Code Remote Control clients

Remote Control has two kinds of remote client for a Claude Code session on your machine: the Claude mobile app and claude.ai/code in a browser. A few slash commands respond differently depending on which one you use.

| Input | Claude mobile app | Web (claude.ai/code) |
| :- | :- | :- |
| `/mcp` alone | Text summary of MCP server status, not the picker | Directory of claude.ai connectors, with no summary |
| `/config` alone | List of the keys you can set | Opens **Settings > Code** |
| `/config key=value` | Sets that setting | `/config` opens **Settings > Code** instead |

For a quick check of MCP server health, pick up the phone, because the browser won't return the summary.

**Where the two agree.** The `/mcp` subcommands `reconnect`, `enable`, and `disable` run from either client, on the condition that the session runs in an interactive terminal. Leaving out the server name retries every server that has failed or needs authentication:

```text
/mcp reconnect
```

`/output-style` (Claude Code v2.1.269 onward) also behaves alike on both. `/output-style concise` picks a style and the bare command lists them, but only built-in styles appear. Choose a custom style in the session itself.

**A control at claude.ai/code.** For sessions hosted by server mode (`claude remote-control`) or the Desktop app, fast mode is turned on with the **Fast mode** switch in the model menu at claude.ai/code, not with `/fast on`. The session must run v2.1.340 or later, and the cost deserves a look beforehand because the switch applies right away.